In-house defense counsel who are on the receiving end of demand letters more than the sending end need inbound triage rather than help drafting a claim. In the claude-for-legal litigation-legal plugin, the demand-draft skill directs those practitioners elsewhere for that reason, pointing them to the skill that covers the inbound case, `demand-received`.